**Which credential should the Anthropic Terraform provider use in CI, and which on my laptop?**

*I'm new to managing Claude API resources with Terraform. Do I authenticate the same way everywhere?*

No, the recommended method depends on who runs Terraform. For pipelines and other automation against the Claude API, use Workload Identity Federation, in which the job exchanges its own identity token for an access token. When you run Terraform yourself at a terminal, use a profile created by signing in with the `ant` command-line tool:

```bash
ant auth login
```

Before setting up either one, check which scope your resources need, since organization resources such as workspaces require more access than resources inside a workspace.